A team lead at a game studio knows her programmers open their AI coding tool often, but she can't tell whether they dip in for small things or settle in for long stretches of work. The Claude Code ROI guide in the `anthropics/claude-code-monitoring-guide` repository answers this with session duration analysis: knowing how long developers stay in Claude Code sessions helps identify engagement patterns.

The guide tracks duration from the start of each session and sorts sessions into three groups. Sessions under 5 minutes are classed as quick questions or fixes. Sessions of 5-30 minutes are classed as feature development. Sessions over 30 minutes are classed as deep work sessions.

Under this scheme, a three-minute session counts as a quick question or fix, a twenty-minute one as feature development, and an hour-long one as deep work.